A community college instructor is drafting learning outcomes for a unit on working with language models. He remembers that Anthropic once published a course on the subject and wants to see what it promised its students.

Anthropic's Prompt Engineering Interactive Tutorial lists four goals in its README. After completing the course, learners are meant to be able to:

- master the basic structure of a good prompt;
- recognize common failure modes and learn the "80/20" techniques to address them;
- understand Claude's strengths and weaknesses;
- build strong prompts from scratch for common use cases.

He can compare his own draft outcomes with these four. If he cites the course, at `anthropics/prompt-eng-interactive-tutorial` on GitHub, he should note that it is no longer maintained, since it was written for models that have been retired.